**How many conversations break, and on which turn?**

Those two questions are answered before changing any code that edits Claude conversation history: what fraction of conversations has a prefix break, where replayed `thinking` blocks stop matching what preceded them, and at what turn each one first breaks. Both answers come from probing the same test slice. An eval score from the current harness can sit beside them, though 400s from the preserved-thinking check during those runs make it an unclean reference. The two probe numbers form the migration's baseline.